**Tool downloads, Datadog, Honeycomb and fonts from a Claude Code cloud session**

Downloading from releases.hashicorp.com, dl.k8s.io, repo.anaconda.com, nodejs.org, downloads.apache.org or download.eclipse.org is permitted in a new Claude Code cloud environment. A session there can also contact Honeycomb at api.honeycomb.io, Datadog at `*.datadoghq.com` and `*.datadoghq.eu`, and delivery hosts such as fonts.googleapis.com, packagecloud.io and sourceforge.net. Each is on the default allowed domains list, which requires **Limited** network access and a checked **Allow package managers** box. Where the unified HIPAA configuration is applied, check its rules for reachable domains.